For Claude Platform on AWS, the Enterprise Frontier Safeguards (EFS) retention period governs how long Sealed Safety Data is kept, and it is up to 28 days after the request is sent. EFS is in beta. On this platform the customer brings their own storage and stores their own data, under their own access policies and audit logging. Sealed Safety Data is the category holding prompts, responses, and model reasoning, encrypted in Anthropic's format.